**Collecting or silencing traces from the Anthropic C# SDK**

To see what the Anthropic C# SDK does inside an app's OpenTelemetry traces, register one source name with the tracer provider:

```
com.anthropic.sdk.csharp*
```

The trailing asterisk is part of the value. This works from version 12.56.0, released on 2026-10-14, which introduced native support for OpenTelemetry tracing in the client. An app that wants no SDK spans can turn tracing off in code by initializing the client with `OpenTelemetry = false`, or from the environment by setting `ANTHROPIC_OPEN_TELEMETRY=false`.